**From a tool declaration to working Python**

Declaring `{"type": "custom", "name": "run_tests", ...}` on a Claude Managed Agents agent describes a tool, and the client supplies the code behind it. For the Python session tool runner (`client.beta.sessions.events.tool_runner`), that code is a coroutine function. Copy the declared name exactly, define it with `async def`, hand back the outcome with `return`, and mark it with the `@beta_async_tool` decorator from the `anthropic` package.

```python
@beta_async_tool
async def run_tests(test_path: str) -> str:  # named as on the agent
    return "All 42 tests passed."
```